Self-hosted runner sessions on Linux and macOS that had no `gh` received a built-in `gh api` by default in Claude Code 2.1.326, released November 16, 2026. This built-in version worked via Anthropic, which attached the sessions' GitHub sign-in, if any existed. Someone who did not want the built-in `gh api` could switch it off with `--use-anthropic-gh false`.